**Briefing: Zoom Phone scopes for roles and the private directory**

*Where this comes from.* The Zoom plugin in Anthropic's knowledge-work-plugins repository ships a reference, `granular-scopes.md`, that lists the granular OAuth scopes (per-endpoint permission strings) for Zoom API endpoints, based on Zoom's developer docs. Every scope named here carries an `:admin` or `:master` suffix in practice, as in `phone:read:role:admin`.

*Reading and editing roles.* Get role information uses `phone:read:role`, and Update a phone role uses `phone:update:role`. For lists, the resource changes to `list_roles`: both List phone roles and List phone role targets use `phone:read:list_roles`.

*Writing and deleting roles.* The scope `phone:write:role` is listed for two endpoints, Duplicate a phone role and Add phone role targets. Its counterpart `phone:delete:role` is also listed for two, Delete a phone role and Delete phone role targets.

*Role members.* Membership of a role has its own resource, `role_member`. Add members to roles uses `phone:write:role_member`, List members in a role uses `phone:read:role_member`, and Delete members in a role uses `phone:delete:role_member`.

*Private Directory.* Four endpoints manage directory members. Adding members uses `phone:write:private_directory_member`, updating a member uses `phone:update:private_directory_member`, and removing a member uses `phone:delete:private_directory_member`. Listing members uses `phone:read:list_private_directory_members`.

*A naming difference.* The two member lists are named differently. The role list keeps the plain `role_member` resource, while the private directory list uses a `list_` prefix and a plural noun.